**Q: We publish the text from our Claude Message Batch automatically. In Rust, which check separates finished replies from partial ones?**

Check the stop reason, the field that says why the message ended. `MessageBatchResult::Succeeded` is not enough, because a succeeded result can hold a message that was refused or cut off. In the Anthropic Rust SDK, match `&result.message.stop_reason` and accept `result.message.text()` as the finished reply only for `Some(StopReason::EndTurn)`:

```rust
use anthropic::types::messages::StopReason;

let id = line.custom_id;
match line.result {
    MessageBatchResult::Succeeded(result) => match &result.message.stop_reason {
        Some(StopReason::EndTurn) => println!("[{id}] {}", result.message.text()),
        other => eprintln!("[{id}] Stopped: {other:?}"),
    },
    other => eprintln!("[{id}] {}", other.kind()),
}
```

Put your publishing step in the `EndTurn` arm. `StopReason` is imported from `anthropic::types::messages`, one level above the `batches` module.